A "Surprise me with something new" button is an example of a Claude artifact (an interactive app built in conversation) calling Claude. In a bucket list app, tapping it sends the user's saved experiences to Claude and asks for one they have not yet considered that fits the patterns in their choices. The app also shows Claude's reasoning. Claude generates the recommendation on the fly, so it does not come from static logic in the app.